**Worked Example: One Afternoon With Paddle in Claude**

Consider a developer at a small company that has a Paddle account. She finds Paddle among the plugins on the Claude marketplace, at claude.com/marketplace/plugins/paddle, where an "Add to Claude" link appears. The listing says the plugin lets Claude read her Paddle account data and take actions in pricing, billing and integration workflows. It works through the Paddle MCP server, a Model Context Protocol server whose tools an agent can call.

**First request: understand the numbers.** She asks for a report on revenue and an analysis of refunds. This matches the listing's claim that a connected agent can generate reports and analyze revenue, refunds and transaction patterns.

**Second request: build the integration.** She asks the agent to generate integration code and to configure webhooks, which are notifications sent between systems when an event occurs. The listing names both tasks.

**Third request: test the result.** She asks the agent to simulate events so that she can check her integration. Simulating events for testing is the third development capability that the listing states.

**The tools involved.** All of her requests go to a server for which the listing names four tools: `search`, `execute`, `show_metrics_chart` and `report_missing_tool`.

Her session illustrates both halves of the plugin's stated purpose. The revenue report and refund analysis depend on reading account data, and the webhook configuration is an action in an integration workflow.